**When a person from an unpaired workspace can use `@Claude`**

A colleague who belongs only to Slack workspaces that have no Claude organization can still get help in an Enterprise Grid channel shared with your paired workspace. Three things must be true: yours is the only Claude organization paired in the Grid, their workspace has the app added, and Slack reports a home workspace, meaning the workspace listed on their account. Members of your paired workspaces are served in this situation as well. These outcomes come from the workspace check that Claude Tag runs on each sender.